The `name` field of a `tool_use` block (`Name` in C# and Go) holds the requested action when Claude Opus 5.6 does computer use through the `computer_toolset_20260801` toolset. An agent loop should read it there, not from `input.action`. The same block has a `toolset_name` field, spelled `toolsetName` in Java and PHP and `ToolsetName` in C# and Go. The loop echoes that value on the result that answers the block.